An accounting manager wants ready-made help for close week, but at her company an administrator decides which add-ons staff can install. What she is looking for is the Finance plugin for Claude Cowork. It streamlines finance and accounting workflows, from journal entries and reconciliation through financial statements and variance analysis, and it ships with `/variance-analysis` plus seven other close-week skills.

She doesn't have to wait for approval to get her monthly commentary drafted. The plugin is optional for that job. If her admin manages plugins and Finance isn't available yet, she can skip the installation and give Cowork a plain prompt asking it to compare actuals to last month and to budget and explain the movements. That prompt works without the plugin.